A platform engineer, Sofia, has written a filter that inspects an agent's web requests, and she asks what happens to connections the filter cannot look inside. Anthropic's Sandbox Runtime (srt) offers `network.refuseOpaqueTunnels`, which refuses every tunnel that the `filterRequest` callback cannot see into. That covers an HTTP CONNECT that would not be TLS-terminated or that carries no TLS, and every SOCKS CONNECT. Each refusal is recorded as a violation.

Sofia should weigh two consequences before turning it on. HTTPS works only if `tlsTerminate` is set, the experimental option that decrypts HTTPS in-process, since an unterminated CONNECT is opaque. And SSH carried over CONNECT through the proxy, such as a `GIT_SSH_COMMAND` setup, stops working. The option is read when the proxy starts, and `updateConfig` does not change it.